Construction estimates in a contractor's bidding tool start on Claude Haiku 5.5 and move to Claude Fable 5.2 when a job gets complicated. The router currently deletes `thinking.block_binding` at every handoff as a precaution.

That object sets how the Claude API treats replayed `thinking` blocks whose earlier history has changed (the preserved-thinking check). It can stay in place across the switch on two conditions. The beta header `thinking-binding-controls-2026-08-01` must go with each request, and every model in the route must accept the object with the `thinking` type being sent.

On models that run the check, that type is `adaptive`:

```json
"thinking": {"type": "adaptive", "block_binding": {"prefix_mismatch_behavior": "drop_block"}}
```

A route breaks the second condition if it sends `enabled` to Claude Fable 5.2, `"between_tools"` to Claude Sonnet 5.5, or `"disabled"` to any model.